**Where does Claude for Desktop keep MCP logs?**

The folder depends on your operating system. Claude for Desktop writes its logging related to the Model Context Protocol (MCP) to log files in these directories:

- macOS: `~/Library/Logs/Claude`
- Linux: `~/.config/Claude/logs/`

Inside, you'll find `mcp.log`, which covers MCP connections and connection failures in general, and files named `mcp-server-SERVERNAME.log`, which hold the stderr output of each named server. Look in this folder when Claude tries to use a server's tools and the calls fail without a visible message, since checking the logs for errors is the first troubleshooting step in that case.